**Comparing wander-notes and wander-onboarding in Wander.md**

Wander.md, a plugin in the Claude marketplace, includes two components with similar names, wander-notes and wander-onboarding. They sit beside a third component, Wander, which connects to mcp.wander.md. The plugin's marketplace listing gives the two different jobs, set side by side below. A vault, in the listing's wording, is where wander-notes keeps images and files.

| Topic | wander-onboarding | wander-notes |
|---|---|---|
| Overall job | Starts a person on Wander | Searches, reads, creates, edits and organizes Wander notes |
| Vaults | Lists the vaults the connection can see and offers a new vault when there is none | Keeps images and files in a vault |
| Writing | Says how writes work | Creates and edits notes |
| Undo | Says how undo works | Undoes changes and shows history |
| Publishing and deleting | Not among its listed tasks | Publishes or deletes a note when asked |

On writing and undo, the listing divides explanation from action. The description of wander-onboarding has it telling the person how these operations work, while the description of wander-notes has it performing them.

Each component carries a condition. With wander-onboarding, the offer of a new vault depends on there being no vault. With wander-notes, a note is published or deleted when that is asked for.

The listing also gives timing guidance for wander-onboarding: it is meant for use when the person first asks about Wander.